**Stopping repeated prompts for trusted commands in Claude Code**

Approving `git status` or `npm test` over and over is unnecessary when you already trust those commands. Claude Code lets you allow particular commands so that Claude stops asking about them on each run, and the place to do it is `.claude/settings.json`. This works in addition to choosing a permission mode. The scope of Claude Code settings ranges widely, with policies for a whole organization at one end and personal preferences at the other.